**Getting matching launch work from several teammates**

Channel leads working on their own launch pieces can get results from Claude in one consistent format if they all run the same process. One person packages that process and passes it on, and the recipients get view-only access, so it runs as its author wrote it. In Claude the package is a shared skill. Team and Enterprise plans support this, provided the organization has not turned skill sharing off.